**`openssl x509` check for private certificates (Claude Desktop on 3P)**

The `openssl x509` command below prints the details that decide whether a private root or intermediate certificate keeps working in Claude Desktop 19.28495.1 or later on 3P (third-party inference). Save one certificate by itself in PEM format as `corp-ca.pem`, then run it in a terminal:

```bash
openssl x509 -in corp-ca.pem -noout -text
```

The certificate keeps working if the output shows `CA:TRUE` and any extended key usage includes `TLS Web Server Authentication`. Do this for each private root and intermediate certificate in the chain, before devices update.